An editor at a trade magazine knows that a style guide is handed to every session of a Claude Managed Agents deployment. He wants to see what it is called, where it comes from and whether a note for the model accompanies it. In the `anthropic_beta_deployments` data source of the Anthropic Terraform provider, a `document` block under `items.initial_events.user_message.content` carries those three details as read-only attributes.

`title` is a String with the title of the document. `context` is a String with additional context about the document for the model. `source` is a nested object that gives the source of the document data, with the variants `base64`, `file`, `text` and `url`. The block is part of a user message within `initial_events`, the events sent to each session immediately after creation.